**Caching helped, a shorter prompt helped: what about both?**

Imagine prompt caching and a trimmed prompt each cut the wait on a Claude API workload when timed separately. Adding the two savings on paper gives no dependable figure for using both, since latency effects don't stack by simple addition. The combined configuration needs its own measurement. Hence the sequence for several changes: each one alone against the current setup first, then those that helped, run together.